How does a security lead confirm that engineers' and analysts' prompts now sit under the same safeguards as customer traffic? At a company that offers Enterprise Frontier Safeguards (EFS, currently in beta) to its customers on Claude Platform, employees use Claude through their own separate organization, called the internal organization. Once EFS has been set up in a new workspace there, the way to verify the result is to open the EFS setup guide and follow the part named "Check your setup".